**Do I have to clean up and reformat my notes before Solve Intelligence can draft an application from them?**

No. Drafting a patent application in Solve Intelligence begins with whatever the attorney already has, for example interview notes or a recording of a client call. Claude, working inside the Solve Intelligence chat assistant, takes in that material whole and builds the application together with the attorney. For figures, chemical structures and sequence listings, it uses specialized tools. The effect, as Anthropic's case study on the company describes it, is that attorneys start from the material they hold instead of spending time reformatting it first.